# Briefing: Limits and Safeguards of the Litigation Counsel Plugin

**Subject.** The `litigation-legal` plugin, published in Anthropic's GitHub repository anthropics/claude-for-legal.

**It does not issue legal conclusions.** The plugin's README states that each output is a draft for attorney review, one that is cited, flagged and gated. The plugin's share of the work is to read the documents, apply the user's playbook, find the issues and draft the memo. The lawyer's share is put in one sentence: "A lawyer reviews, verifies, and decides."

**It marks what needs care.** The README lists three safeguards. Citations are tagged by source, so a reader can tell those that came from a research tool from those that need checking. Privilege markers are applied conservatively to avoid accidental waiver. Filing, sending and executing count as consequential actions and require explicit confirmation.

**It does not replace a matter management system.** The plugin was built for counsel who own many matters at the same time, most of them run by outside firms. For that user the README positions it as a thinking partner. Where LawVu, SimpleLegal or Onit is in place, the plugin works alongside it as a structured reasoning layer.

**It does not bundle its integrations.** Some features refer to Gmail and to scheduled tasks, and these depend on MCP servers that the user configures in their own environment. When they are absent, outputs go to files for manual sending, and the plugin still runs end-to-end. The README calls the integrations "additive." Because no automatic scheduling ships with the plugin, the README recommends a recurring calendar reminder for invoking weekly commands.